**Four misconceptions about streamed thinking summaries**

A Claude API request that sets `display` to `"summarized"` inside its `thinking` parameter can stream a summary of Claude's thinking ahead of the answer. These beliefs about that stream are common and wrong.

*"Every stream opens with a thinking block."* The block is optional. Claude may skip thinking, and in that case the first content is the answer text. Code that insists on a summary before accepting text will reject a valid response.

*"A gap in the output means something broke."* Thinking can come through in big chunks with quiet intervals between them, which is ordinary behavior. Two models add a further wait: with Claude Opus 5.6 (`claude-opus-5-6`) and Claude Sonnet 5.6 (`claude-sonnet-5-6`), nothing of the summary appears until the model has finished reasoning. To give the user something to look at in that interval, use thinking titles, which show status during the pause.

*"The text I printed is all I need for the next turn."* A thinking block also has a signature, and the signature streams last, after the summary text. An application that saves only the printed summary does not have it. When the conversation will continue, build the final message with the SDK's helper, which keeps the signature.

*"Zero data retention eligibility applies with no exceptions."* Streaming thinking summaries is eligible for zero data retention (ZDR), but the eligibility carries a caveat: restrictions apply to Covered Models. Check whether the model you call is one of them before describing the feature as simply eligible.